**Hi! My plugin lives in a separate GitHub repo and its `plugin.json` has a nice description, but people browsing our Claude Code marketplace don't see it until they install. Did I break something?**

Nothing is broken. Before installation, Claude Code can read a plugin's `plugin.json` only when the marketplace entry uses a relative-path source, meaning the plugin's files sit inside the marketplace itself. With any other source type, including `github`, users see only the entry's own fields until they install the plugin.

To show the text up front, set it on the entry in `marketplace.json`:

```json
{
  "name": "formatter",
  "description": "Formats project files",
  "source": { "source": "github", "repo": "your-org/formatter" }
}
```

That entry value keeps showing after install too, even if `plugin.json` sets a different description.